A file name supplied with a Compliance API download from Claude Enterprise should not be used as an output path unchecked. Whether it comes from the `filename` field (in chat messages or Get file metadata) or from decoding `filename*`, keep just its base name, allow only filesystem-safe characters, and refuse it if the first character is `-` or `.`. On the command line, curl's `-J` (`--remote-header-name`) can't read the `filename*` form, so set the name yourself with `--output`.